The issue-triage agent is the workload Anthropic used to measure token-trimming levers on Claude Platform. Running on an earlier Claude model, it worked through 20 real bug reports with screenshots from a public repository. A longer variant of the same job used 2.6 times the tokens. Prompt caching was on, and adding input trimming, specifically image resizing and tool search, lowered the cost of the short run and the long run further.